Learning how to engineer optimal prompts within Claude, comprehensively and one step at a time, is the stated purpose of one of Anthropic's five courses on GitHub. The repository that hosts it, anthropics/courses, lists it in second place and summarizes it as a step-by-step guide to key prompting techniques. Its name is the Prompt Engineering Interactive Tutorial, and its files are in the `prompt_engineering_interactive_tutorial` folder.